`async_tools` is a read-only attribute of the `anthropic_beta_deployment` data source in the Anthropic Terraform provider (public beta). It says whether the agent can keep working and respond to messages while its tool calls run. The setting applies to each session created from the Claude Managed Agents deployment, and the attribute has two nested attributes, `enabled` and `disabled`.

```hcl
output "async_tools" {
  value = data.anthropic_beta_deployment.example.async_tools
}
```